**Avoiding repeated blocks from a Claude Code Stop hook**

A hook on Claude Code's `Stop` event can block Claude from stopping, which becomes a problem if the condition it waits for can never be met. To guard against that, the hook has two options. It can process the transcript, or it can read a flag in its JSON input that reports whether Claude Code is currently continuing because of a stop hook. The flag is `true` in that situation and is named `stop_hook_active`:

```json
{
  "hook_event_name": "Stop",
  "stop_hook_active": true
}
```